`blocked` is the `status` value that the claude-for-manufacturing plugin's quality register record uses when an NCR (nonconformance report) has no locatable requirement. The Quality Register page, which is rebuilt from every row, lists a blocked row together with the open items. It marks the row with the pill *blocked* and gives the reason "no locatable requirement".